**What decides the API version behind `client.Messages.Create`?**

*I inherited a .NET worker that calls Claude through the Anthropic C# SDK. The handover notes don't say which Claude API version it targets. What should I look at to work it out?*

Look at the major version of the `Anthropic` NuGet package, which is the first number in the version string. The C# SDK sends requests with the Claude API version that was current on the day that major version came out, so the major number settles the question. As a reference point, 13.0.0 is the first release on API version `2026-10-21`. If your worker references 13.x, its calls use `2026-10-21`. If it references an earlier major, they use whichever API version was current at that major's release.